**Q: Can someone walk me through what actually happens when I ask Claude about a file on my server? I can't picture how it gets the contents.**

Take the prompt "Write a one sentence description of the code in the ./main.py file", sent to a Claude 4 or later model with the Text Editor Tool enabled. The exchange has three steps.

First, Claude sends a tool use request with this input:

```json
{"command": "view", "path": "./main.py"}
```

Second, your server reads the file with your own implementation, such as a `TextEditorTool` class, and returns the contents as a tool result. Third, Claude replies in text based on the code it received. If the file holds a hello function that prints "hi there", Claude answers that the code prints a greeting.